A developer at an online language school is building a lesson page in React and TypeScript, and wants students to type messages beside the video. She is looking for a working starting point.

The partner-built Zoom plugin in the anthropics/knowledge-work-plugins repository has one. Its file `skills/video-sdk/web/examples/chat.md` includes a TypeScript React component named `Chat` for the Zoom Video SDK for Web. The component imports `VideoClient` and `ChatPrivilege` from `@zoom/videosdk` and takes a single prop, `client`, typed as `typeof VideoClient`. From that prop it obtains the chat client, the object that sends messages and reports history, receivers and privilege.

```typescript
import { VideoClient, ChatPrivilege } from '@zoom/videosdk';

interface ChatProps {
  client: typeof VideoClient;
}

export const Chat: React.FC<ChatProps> = ({ client }) => {
  const chatClient = client.getChatClient();
  // state, effects and markup follow
};
```

Her lesson page passes its video client in as `client`.